**Q: Our PAC script picks a proxy by client subnet using `myIpAddress()`. Commands in Claude Desktop on 3P tasks land on a different proxy than the laptop does. Would pinning the script fix it?**

No, a pinned script behaves the same way. On macOS and Windows, the sandboxed shell (the isolated environment where task commands execute) evaluates the PAC (proxy auto-configuration) script itself. Inside the sandbox, `myIpAddress()` returns the sandbox's internal address, not the device's. That holds for the OS's PAC script and for one pinned from managed configuration with `egressProxyPacUrl`, a key available in Claude Desktop 1.44121.1 or later.

A script that chooses a proxy by client subnet can therefore give the shell a different answer than it gives the device. Review any rule in your script that tests the device's address.